**`resume: sessionId` for rewinding after a session ends (TypeScript)**

Passing `resume: sessionId` to `query()` in the TypeScript Claude Agent SDK reopens a completed session so that `rewindFiles()` can restore files to a stored checkpoint. The session ID comes from the `session_id` of a stream message in the original run. Spread in the same checkpointing options, and use an empty prompt, which opens the connection. `target.id` is a saved checkpoint UUID from a prompt that started a turn.

```typescript
const opts = {
  enableFileCheckpointing: true,
  permissionMode: "acceptEdits" as const,
  extraArgs: { "replay-user-messages": null }
};

const rewindQuery = query({
  prompt: "", // Empty prompt to open the connection
  options: { ...opts, resume: sessionId }
});

for await (const msg of rewindQuery) {
  await rewindQuery.rewindFiles(target.id);
  break;
}
```